The general counsel of a logistics company cannot say which lawyer owns which open file, because the details are scattered across engagement letters, inboxes and spreadsheets. She also has to brief leadership on rules that are coming into force. The Claude for Legal gallery has an artifact, meaning an interactive tool used in Claude, for each problem. Matter board pulls engagement letters, emails or spreadsheets into one board of open matters and shows the owner, the next step and the next deadline for each. Regulatory horizon scan places upcoming regulations on a timeline, working from what the company does and where it operates, and ranks them by impact with links to the sources.